**How the tool search tool handles data**

The tool search tool (`tool_search` on `/v1/messages`) is a server-side tool that Anthropic runs. On each call it searches the tool definitions in the request in memory, and it stores nothing after the response. In the Claude Messages API it is eligible for zero data retention, under Legacy ZDR and the beta Enterprise Frontier Safeguards ZDR, but it is not eligible for HIPAA readiness.